A wrong total came out of one of Hana's test questions for her accounting tools, and she cannot tell whether the agent chose the wrong tool, passed a bad input or misread the output. All she has is the final number.

The system prompt in the Claude Cookbook "Tool evaluation" notebook (published September 10, 2025, Python, model `claude-sonnet-4-6`) asks the agent to write an account of its work inside `<summary>` tags. That summary must explain five things:

- the steps taken to complete the task;
- which tools were used, in what order, and why;
- the inputs provided to each tool;
- the outputs received from each tool;
- how the agent arrived at its response.

The notebook extracts this text and stores it under `summary` in each task's result. Hana can read it beside the expected and actual answers and look for the step where the total went wrong.